Lucía's craft brewery has a dry, playful way of talking to customers, yet the headlines in her drafted campaign briefs read as though any company could have written them. She rewrites each one by hand.

In Claude Cowork, the fix is to point Claude at the style guide. Lucía places her brand guidelines file in the working folder, which is the folder she has given Claude access to in the Claude desktop app, alongside the strategy notes and brief template. Then she ends her prompt with:

```
Keep the voice consistent with our brand guidelines.
```

The phrase "consistent with our brand guidelines" points at that file in the folder. Headlines and copy come back sounding like the brewery's own voice and not like a template. The guidelines file needs to be in the folder for the phrase to have something to refer to.